During a long refactor, Claude opened a terminal window for Diego, a DevOps engineer, and he started a second interactive Claude Code conversation in it to debug a deploy script. The next morning, in his own terminal, that conversation is missing from the `claude --resume` list, and `claude --continue` brings up something else.

Claude Code is behaving as designed. An interactive session started inside another session doesn't appear in the session picker in terminals the user opened, and `claude --continue` skips it there too. Diego can still reach it by ID. Sessions are saved to local `.jsonl` transcript files, and the ID comes from the transcript file's name:

```bash
claude --resume <session-id>
```

There is one exception: if the session wasn't saved, it can't be resumed.